**Q: I was poking around and saw `usage.output_tokens_details` mentioned for Claude. Our C# app is on SDK 12.23.0, and I can't find it. Am I looking in the wrong place?**

You're one release short. The Anthropic C# SDK added support for `usage.output_tokens_details` in version 12.24.0, released on 2026-05-28. Your version, 12.23.0, dates from 2026-05-21 and came before it.

Upgrading to 12.24.0 or later also picks up the two other additions from that release: support for the `claude-opus-4-8` model and support for mid-conversation system blocks. If your team plans to try `claude-opus-4-8` from C#, the same upgrade covers both the model and the usage field you were looking for.